The internal organization link is made during the setup steps on the Verification Portal's **Enterprise Frontier Safeguards** card. Those steps can either create the company's internal organization or link one. The internal organization is the one for the company's own use of Claude, kept apart from the organization carrying customer traffic when the company offers Enterprise Frontier Safeguards (EFS) on Claude Platform. Once made, the link can't be undone.